After a reorganization, a drone manufacturer split one large GitHub repository into five. The tooling engineer now has to bring each Claude Tag Access bundle in line with the new layout, and the plugins in those bundles need changing too. He would rather script the job than edit bundles one by one.

The Claude Tag API covers both parts. On December 3, 2026, it gained endpoints that read and replace the GitHub repositories in an Access bundle, and endpoints that read and replace the plugins in one. His script can read what a bundle holds, work out the new set, and replace it.

The endpoints were released in beta for Claude Enterprise organizations, and requests to them carry this beta header value:

```
experimental-claude-tag-2026-10-21
```